**Runbook: recovering an outcome's state after a Python worker restarts**

Use this procedure when a worker was listening to a Claude Managed Agents event stream, went down, and may have missed `span.outcome_evaluation_end`, the event that closes a grading cycle. It applies to outcomes (beta, header `managed-agents-2026-04-01`), where an agent revises a deliverable until a grader accepts it against a rubric. It assumes an `Anthropic()` client named `client` and the `session` object.

**1. Ask the session for its status.** Polling is an alternative to the stream. `GET /v1/sessions/{session_id}` returns an `outcome_evaluations` array, and every entry has a `result`.

```python
session = client.beta.sessions.retrieve(session.id)

for outcome in session.outcome_evaluations:
    print(outcome.outcome_id, outcome.result)
```

**2. Decide whether to wait.** If `result` reads `pending`, `running` or `evaluating`, the evaluation has not completed, so repeat step 1 later. A line such as `outc_01a... satisfied` shows a finished evaluation.

**3. Collect the output.** The agent saves its deliverables under `/mnt/session/outputs/` in the sandbox, and the Files API is how you retrieve them. The list call goes through `client.beta.files` with the beta header, which the `scope_id` filter requires. The download call uses `client.files`.

```python
files = client.beta.files.list(scope_id=session.id, betas=["managed-agents-2026-04-01"])
for file in files:
    print(file.id, file.filename)

if files.data:
    content = client.files.download(files.data[0].id)
    content.write_to_file("/tmp/output.txt")
```

**4. Retry before escalating a missing file.** Files are listed shortly after the agent finishes writing them, which can be a few seconds after the session turns idle. Pause briefly and run the list call again. Any file that appears in the list is fully uploaded.